**Q: I'm new to this and a little nervous. Could the call list skill email a prospect or move a deal along without checking with me?**

A: Its instructions forbid both. The `call-list` skill in Anthropic's Small Business plugin, which prepares an owner's daily sales calls, sets three approval gates for Claude. The first is "Never send emails automatically": follow-up drafts are presented for your approval only. The second is "Never create calendar blocks without owner confirmation", and the proposed list is shown to you first. The third is "Never update HubSpot deal stages automatically." Together the gates cover your outgoing mail, your calendar and the stage of each deal in HubSpot.